Detecting a rewritten Access Transparency history on Claude Platform takes two checks in the beta transparency log. First, a signature made by a key that appears in Anthropic's published key fingerprints establishes that the signed log summary originated from Anthropic's log. Second, a consistency proof starting at the previously stored summary establishes that entries seen earlier were only added to. The second check depends on the customer having kept that earlier summary, which is called a checkpoint.